**Can Claude itself reach into my systems when I use tool use in the Claude API? I'd like to know who does what before I wire it up to our order service.**

Claude never runs anything on its own. Tool use is a contract with two sides. Your application states which operations exist, such as looking up an order, and what shape their inputs and outputs take. Claude determines when to call one of those operations and how. Its call is only a structured request. Your code carries out the operation, or Anthropic's servers do in the case of tools that Anthropic runs, and the result then flows back into the conversation so that Claude can continue. For your order service, the code that touches it is code that you wrote and run.